# Case study: mining support tickets with Projects

A support analyst has an export of tickets and keeps returning to it with new questions. The analyst has an Enterprise Chat seat and no repository to work with.

**Getting in.** Projects, where Claude coordinates related work by starting a thread for each task, are in public beta on Pro, Max, Ultra, Team, and Enterprise plans. Enterprise Standard and Chat seats don't include Claude Code, so the analyst has no Code tab. The entry point for these seats is **Projects** in the sidebar at claude.ai.

**Telling the two kinds apart.** The analyst has used classic projects before. Those are the earlier kind of project in claude.ai chat and Cowork, which collect conversations and reference files in one group and don't have threads. The ticket work calls for the newer kind, which does.

**Supplying the material.** Projects handle work that isn't code. The analyst uploads the documents instead of adding a repository, and a folder of contracts would be handled the same way.

**Asking.** The first request reads:

> Find the ten most common integration mistakes in these tickets.

The analyst adds several more questions to make a batch, tells Claude to begin without asking for confirmation, and walks away.

**Collecting results.** Threads deliver each write-up as a file in the project's **Context** tab.

**Repeating part of it.** Should one of the analyses be needed regularly, the analyst can ask Claude to put that part of the work on a schedule as a cloud scheduled task.